**Last time I upgraded a security tool I had to reconfigure everything. What changes when I move to a newer `axt-verify`?**

Only the binary. Reinstall Anthropic's verifier for the Access Transparency transparency log (beta) the same way as before, with Go 1.27 or newer:

```bash
go install github.com/anthropics/axt-verify/cmd/axt-verify@latest
```

After that, keep running it with the same `--org` value, the same `--state` file and the same schedule.

There is no need to time the upgrade to the moment your log adopts a new leaf version (the entry format for events). A newer release also rebuilds the earlier leaf versions, so until the log starts writing the new one, it verifies your log just as the previous release did.